Deloitte forecast in Anthropic's 2026 State of AI Agents report that organizations will pivot from exploring agentic AI to scaling it in 2026, by redesigning workflows and entire business units. The firm saw a hybrid human-machine workforce coming into focus but said technical deployment is only half the challenge. The deeper risk, according to Deloitte, is failing to sustain behavior change after workflows are transformed.